A Claude Managed Agents (beta) cloud sandbox, the Linux container behind a `cloud` environment, uses Ubuntu 24.04 LTS as its operating system on the x86_64 (amd64) architecture. Memory goes up to 8 GB and disk space goes up to 10 GB. Network access follows one of two modes, `unrestricted` or `limited`, and the mode is configured on each environment.